If the files in a Claude Managed Agents session still matter, weigh that before choosing how to handle the session after a risk detection fix. An administrator has two options for each existing session of the flagged agent: update its tools or archive it. The option that can lose files, and that offers no way back afterward, is archiving.